**Delivery texts that nobody proofreads**

Marisol builds the ordering app for a small bakery chain. Until now a staff member typed each "your cake is ready" message by hand. She plans to have Claude write them through Claude Platform and let the app send each one the moment it comes back.

That plan removes the person who used to read every message. When an app passes Claude's reply straight to a user, no one checks it first, and the customer receives exactly what Claude wrote. Marisol's prompt therefore has to tell Claude three things up front:

- **Where the reply goes:** a text to a customer's phone, sent unreviewed.
- **How it should look:** for her app, short plain text.
- **What to leave out:** for her app, promotions and serving suggestions.

With those details in the prompt, Claude can write a message that the app can use as written.